# Porting Notes: Moving Setter-Style Java Code to the Anthropic Java SDK

Code that fills in a request bean with setters needs four adjustments before it fits the Anthropic Java SDK, the Java library for the Claude API.

**The call itself.** Each request is an instance of a `Params` class, handed to the client method that matches it. The SDK deserializes the reply into a Java object. For Messages, the input type is `com.anthropic.models.messages.MessageCreateParams`, the method is `client.messages().create(...)`, and the output type is `Message`.

**Setters become copies.** Neither request nor response objects expose setters. Where old code mutated a field, new code calls `toBuilder()`, changes the value, and builds a second object:

```java
MessageCreateParams params = MessageCreateParams.builder()
    .maxTokens(1024L)
    .addUserMessage("Hello, Claude")
    .model(Model.CLAUDE_OPUS_5_6)
    .build();

MessageCreateParams roomier = params.toBuilder()
    .maxTokens(2048L)
    .build();

Message message = client.messages().create(roomier);
```

After these lines, `roomier` carries a limit of 2048 and `params` still carries 1024, because edits to a builder never reach an object that was built earlier.

**Two kinds of class skip the builder.** Most classes offer a builder and `toBuilder()`, but unions (types that hold one of several variants) and enum-like classes offer neither one. A union comes from a static method such as `ContentBlockParam.ofText()`. An enum-like value comes from a constant, as `Model.CLAUDE_OPUS_5_6` does above, or from `of()` when no constant exists for it.

**Half-filled objects are rejected.** A bean can sit around with required fields empty. Here `build()` normally throws an `IllegalStateException` when a required body parameter or property is unset. Ported code that deliberately left one out has to say so by passing `JsonMissing.of()`, from `com.anthropic.core.JsonMissing`, to that builder method. Only some required parameters can be dropped this way.